Does the customer use your product, or does it purchase Claude API access from you? The answer decides one field when you register it through `POST /v1/user_profiles`. A product customer needs no setting, since profiles default to `application`. A buyer of API access is marked `"passthrough"`. The field is `access_type`, and this Python call for a product customer omits it:

```python
profile = client.user_profiles.create(
    name="Example Corp",
    external_user_details={"reference_id": "cust-123"},
)
```